# What type is my result? A reference card for raw-schema responses

After a structured outputs request, in which the Claude API returns JSON that follows the schema you sent, the value you end up holding varies by SDK. This card covers schemas passed as plain JSON, for example to `claude-opus-5-6`.

**TypeScript: an inferred type or `unknown`.** Calling `client.messages.parse()` with the `jsonSchemaOutputFormat()` helper gives you `parsed_output`. Declaring the schema `as const` lets the compiler derive that property's type from the schema. Imported and generated schemas leave it as `unknown`. A precise type is no proof of validation: this helper, in contrast to the Zod helper `zodOutputFormat()`, runs no check on the response, so a breach of a constraint that the API doesn't support, such as `minimum`, passes unnoticed.

**Go: your own struct.** Here `message` is the API response, and `ContactInfo` is a struct whose `json` tags match the schema's properties.

```go
for _, block := range message.Content {
	switch variant := block.AsAny().(type) {
	case anthropic.TextBlock:
		var contact ContactInfo
		json.Unmarshal([]byte(variant.Text), &contact)
	}
}
```

**C#: a `JsonElement`.** Filter the content down to the first `TextBlock`, then deserialize its text.

```csharp
if (response.Content.Select(block => block.Value).OfType<TextBlock>().FirstOrDefault() is { } textBlock)
{
    var contact = JsonSerializer.Deserialize<JsonElement>(textBlock.Text);
}
```

**Java: a Jackson `JsonNode`.** Stream the content, flatten it to text blocks, take the first, and read its string as a tree.

```java
String json = client.messages().create(createParams).content().stream()
    .flatMap(contentBlock -> contentBlock.text().stream())
    .findFirst().orElseThrow().text();
JsonNode contact = new ObjectMapper().readTree(json);
```

When no text block is present, these snippets behave differently. The Java chain throws at `orElseThrow()`, the C# `if` body is skipped, and the Go `case` never runs.